**Import path for the Rivet Team Chat client?**

The getting-started pattern in the Zoom plugin from Anthropic's knowledge-work-plugins repository imports `TeamChatClient` from `@zoom/rivet/teamchat`. It is written in JavaScript, and the client is created with `new TeamChatClient({...})` inside an async function that is invoked immediately:

```javascript
import { TeamChatClient } from "@zoom/rivet/teamchat";

(async () => {
  const teamchatClient = new TeamChatClient({
    // clientId, clientSecret, webhooksSecretToken, installerOptions, port
  });
})();
```

The rest of that example, including registering an event handler and starting the server with `await`, also sits inside the same async wrapper.